**My slow tool writes log lines as it works, yet Claude hears nothing until the very end. I'm running Anthropic's sample Python loop for async tools. Bug?**

It's a deliberate omission that keeps the program short. In that loop for the Claude Messages API, `take_finished` is the function that waits for results and collects them, and it handles only calls that finish. A call that is still running contributes nothing, however much output it has produced. To send progress updates, meaning new output from a call that hasn't ended, extend `take_finished` so that it handles and collects new output too. You also have to change `add_results`, the function that puts results into `messages`.